Anthropic's guide on scaling agentic coding contrasts two kinds of organization. Companies that successfully deploy agentic coding at scale, it says, gain faster development cycles and free their engineers to focus on architecture and innovation rather than repetitive implementation tasks. Organizations that approach the transformation haphazardly often meet adoption resistance and inconsistent results, and they miss opportunities to fundamentally reimagine how software gets built.